In "Claude on Google Cloud", a Claude Academy course on using Claude models on Google Cloud, learners do four kinds of work. They implement core API features, streaming and tool use among them. They build systematic pipelines for prompt evaluation. They also come to understand RAG (retrieval augmented generation) systems and investigate agent architectures.